A programming tutor built on the Claude API sends a student's question and the model declines it. The conversation does not have to end at that point, because a different model is usually, though not always, able to respond. The tutor's code can pass the request along and keep the student's later turns on the model that replied. The signal that starts this handoff is `stop_reason: "refusal"` on the declined response.